**Where tres-import-contacts fits in the TRES contacts workflow**

The tres-import-contacts skill in the TRES Finance plugin for Claude Code is the second half of a two-part contacts workflow. First the user exports unidentified addresses with the export-3rd-party-contacts skill and fills in names and tags; tres-import-contacts then pushes those labels back into TRES. Any other CSV or XLSX that maps addresses to names is also accepted. The skill is not meant to trigger when the user wants to export unidentified addresses, or to view or search the existing address book.